**Q: Local MCP server, mixed fleet of Windows, macOS, Linux, one Claude Desktop on 3P config. Where do the per-OS commands go?**

For a local (`stdio`) entry in `managedMcpServers`, the entry itself carries the Windows values of `command`, `envHelper`, and `args`. The values for other systems go under `platformOverrides`, where `darwin` stands for macOS. Each override replaces the whole value, so write `args` in full there. Claude Desktop versions from before `platformOverrides` use the entry's own values everywhere, so update macOS and Linux devices first.

File placement matters as well. Every file that `command`, `envHelper`, or `args` names, plus any script that `envHelperArgs` names, should be installed in a folder that only administrators can change.